**Q: We already built a server on `mcp.server.Server`. I assumed the Python Agent SDK only takes in-process servers that come out of `create_sdk_mcp_server()`. Do we have to rewrite ours?**

No rewrite is needed. The Claude Agent SDK for Python lets you use your own `mcp.server.Server` object as an in-process MCP server. Write the `McpSdkServerConfig` dict yourself and set all three of its fields: `type` as `"sdk"`, `name` as a string, and `instance` as your server object.

```python
# my_server is your existing mcp.server.Server object
config = {
    "type": "sdk",
    "name": "inventory",
    "instance": my_server,
}
```

None of the three keys is optional. `create_sdk_mcp_server()` is the other way to get an `McpSdkServerConfig`, and the hand-written dict is the route for a server object you already have.